A back-end call is the usual way for a web app to use the Claude API. The front end, which runs in users' browsers, sends its requests to a back end that you operate. That back end holds the credential, such as a Developer API key, and makes the call to Claude. The credential stays out of browser code because anyone who uses a webpage can read a credential placed in that page's code.